**Worked example: a blocked network request in an OpenShell sandbox**

Suppose an agent is running in an NVIDIA OpenShell sandbox, and a user has asked it to download a file that the task depends on. The download fails with `policy_denied`, which means that the sandbox's policy refused the request.

*Does a skill cover this?* It does. The skill named `openshell-policy-advisor`, headed "OpenShell Policy Advisor", lists a returned `policy_denied` as one of its three triggers. The other two are a sandbox that mentions `policy.local` and a sandbox that needs a narrow network policy proposal, so either of those would also have led the agent to this skill.

*What does the agent do first?* Following the skill, it does not repeat the download yet. It opens `/etc/openshell/skills/policy_advisor.md` and reads it. It then inspects `http://policy.local/v1/policy/current` to see the policy as it currently stands.

*What comes between that and the retry?* The agent submits the narrowest proposal it can and waits on the result.

*When may it try the download again?* The skill's wording is "retry only after approval with `policy_reloaded: true`". Three possible states show how that rule applies:

| State of the proposal | Retry the download? |
|---|---|
| Submitted, not yet approved | No |
| Approved, without `policy_reloaded: true` | No |
| Approved, with `policy_reloaded: true` | Yes |

Only in the last row does the agent send the request a second time. In the first two rows the skill's condition has not been met, and the download stays unsent.